**Q: My understanding is that the employment-legal plugin saves my setup answers under a config folder in my home directory, not inside the plugin's own files. Have I got that right?**

Yes. The `cold-start-interview` skill of the `employment-legal` plugin (anthropics/claude-for-legal) writes your completed practice profile here:

```
~/.claude/plugins/config/claude-for-legal/employment-legal/CLAUDE.md
```

If the parent directories don't exist yet, the skill tells Claude to create them. A CLAUDE.md also ships with the plugin at `${CLAUDE_PLUGIN_ROOT}/CLAUDE.md`, but that one is the template: it supplies the scaffold of headings for the profile, while your finished answers go to the config path. The plugin's README says the configuration stored at that path survives plugin updates.